**Q: Size and count limits when Claude uploads files to a connected app?**

They depend on where you're sending from. File transfers with connectors are in beta, and the sending limits are:

- **Claude Code on your computer:** up to 500 MB per file and up to eight files at a time.
- **Chats and Claude Code on the web:** up to 10 files at a time and up to 500 MB in total. Files you attach can be up to 400 MB each.

The 500 MB figure is per file in the first case and a combined total in the second. The receiving app can be stricter, since it can set a lower size limit or accept only some file types.